An MCP server can avoid trusting each agent platform one by one if a company's identity provider stands between the agents and the server, because the server then needs to trust only that provider. Okta was building support for this arrangement as of December 8, 2026, while Defakto, an agentic identity provider (IdP), already had it. The arrangement is part of Workload Authorization Grant (WAG), an open OAuth-based standard for agent access.